**Where the MCP tunnel proxy container gets its settings**

Two read-only mounts supply the `mcp-proxy` service with its settings and certificates when Claude Platform's MCP tunnels (research preview) run under Docker Compose:

```yaml
volumes:
  - ./config/mcp-proxy.yaml:/etc/mcp-gateway/config.yaml:ro
  - ./data:/data:ro
```

The reference settings are `listen_addr: ":8080"`, `log_level: info`, a `tunnel_domain`, `tls.cert_file: /data/tls.crt`, `tls.key_file: /data/tls.key` and a `routes` map, with `shutdown_timeout: 30s` added in the programmatic-access flow. The TLS paths resolve inside the second mount. Inside the container, the settings appear at `/etc/mcp-gateway/config.yaml`; on the host, the file you write is `config/mcp-proxy.yaml`.